A subscription whose price quietly climbs over time is the kind of small detail that one Claude marketplace listing says its users won't miss. The listing uses this case to illustrate a broader aim: keeping the whole financial picture in view. The claim appears on the page for Moneytree, a plugin that connects a person's finances to Claude.